**Why a reminder assistant cannot assume Claude has a clock**

Any request that depends on the precise moment it was made needs the exact current time. That value is missing when Claude works without tools: today's date may be known to it, while the exact time is not. In the Claude Academy course "Claude with Google Cloud's Vertex AI", this gap is the reason the reminder project starts with a developer-written custom tool called "get the current date time".